**How to get a finished chess game reviewed with the Chess Analysis plugin for Claude**

1. Add the plugin. Chess Analysis appears in the Claude marketplace with an "Add to Claude" link.

2. Gather the game record. The plugin's chess-analysis component is meant for finished games supplied in any of three forms: a PGN (a file format for recording chess games), a pasted list of moves, or a score sheet.

3. Paste the game and ask your question. The chess-analysis component is written for requests such as a general review or analysis of the game, a question about where you went wrong, a question about why you lost, or a question about which moves were blunders. Once the finished game is pasted, Claude has the Stockfish engine check every move, which shows where the game turned.

4. Read the explanation. The marketplace listing says Claude explains the blunders and the stronger moves.

5. Print the result. The plugin gives you a page to print, with boards and a chart.

The same plugin also works when you have individual positions to look at and no full game. It takes chess positions or puzzles, up to twelve of them in one PDF.